Carlos maintains a spreadsheet of the plugins in his firm's Claude Enterprise organization, typing in each title, author and date by hand. Get Plugin (`GET /v1/organizations/plugins/{plugin_id}`) in the Claude API's Plugins API supplies those columns. This excerpt comes from an example 200 response:

```json
{
  "id": "plugin_01JyHfbRkZvD1gW7oTqXc3Ne",
  "type": "plugin",
  "name": "code-review-helper",
  "display_name": "Code Review Helper",
  "description": "Reviews pull requests against your team's conventions.",
  "manifest_version": "1.2.0",
  "marketplace_id": "marketplace_01HxQ3v9KpZ2mTn8RwLc4Ys7",
  "owner": {"type": "organization"},
  "created_at": "2026-03-14T09:26:53.589793Z",
  "updated_at": "2026-03-14T09:26:53.589793Z",
  "created_by": {
    "email_address": "user@example.com",
    "type": "user_actor",
    "user_id": "user_01WxYzAbCdEfGhJkMnPqRsTu"
  }
}
```

Carlos can fill his title column from `display_name` or `name`, his author column from the `email_address` or `user_id` inside `created_by`, and his date columns from `created_at` and `updated_at`. The `manifest_version`, `marketplace_id` and `owner` fields give him three further columns that his manual list never had.